**`ScheduleWakeup` with `stop: true` (Claude Agent SDK, TypeScript)**

`stop: true` turns a `ScheduleWakeup` tool call into a cancellation: it cancels pending wakeups and does not schedule a new one. A recurring cron job from `/loop` is not cancelled by it. In the output, `stopped` is true, which requires Claude Code v2.1.202 or later. `cancelledWakeups` gives the number of pending wakeups cancelled, with 0 meaning that nothing was pending, and it requires Claude Code v2.1.206 or later.

```typescript
// Excerpt of ScheduleWakeupOutput
type ScheduleWakeupOutput = {
  stopped?: boolean;
  cancelledWakeups?: number;
};
```